Five kinds of customization let a firm adapt Anthropic's financial agents to its own practice. Uncovered workflows are added by copying the existing structure; an agent's scope is changed in `agents/<slug>.md`; branded PowerPoint layouts are taught to Claude with `/ppt-template`; house terminology, processes and formatting standards go into skill files; and data providers or internal systems are swapped in through `.mcp.json`. This tuning is expected because Claude for Financial Services (anthropics/financial-services) presents its agents and plugins as reference templates.